Permanent loss of a channel's Claude Tag sessions and memory can follow from an edit that looks small in a pull request. A diff that swaps the IDs in the `slack` argument counts, and so does a diff that drops the resource block; running `terraform destroy` is the third route. Each one destroys the Terraform channel resource, `anthropic_beta_claude_tag_slack_channel`, which takes the channel out of Claude Tag (beta API, Claude Enterprise organizations only) with no undo. Their plans fail only while `deletion_protection` remains `true`.